A skill file can show a slash usage line while its metadata sets `user-invocable: false`. One example sits in the partner-built Zoom plugin of Anthropic's knowledge-work-plugins repository, where these frontmatter lines open the SKILL.md:

```yaml
name: plan-zoom-integration
argument-hint: "<what you want to build>"
user-invocable: false
```

Further down, under a Usage heading, the file still lists `/plan-zoom-integration $ARGUMENTS`, and the hint describes the argument as the thing the user wants to build. The file in question defines the plan-zoom-integration skill.